Next month's answers ended up in a pub-quiz agent's notes, and the volunteer hosts can browse old drafts on a history page. The developer removed the note, yet the answers still show there.

In a Claude Managed Agents memory store (beta), deleting a memory doesn't delete its memory versions, the immutable `memver_...` records that each mutation creates. They belong to the store, so the content remains in history. Redaction is what scrubs it out, while keeping the record of who did what and when. In Python, where `mem` is the memory, `store` its store and `version_id` a version holding the answers:

```python
client.beta.memory_stores.memories.delete(mem.id, memory_store_id=store.id)

client.beta.memory_stores.memory_versions.redact(
    version_id,
    memory_store_id=store.id,
)
```

A version that is the current head of a live memory can't be redacted. Delete the memory or write a new version first.